A startup built its market-research product on Claude Managed Agents and wants the dashboard to show what the agent is doing during long jobs. An engineer searches the agent's configuration for a switch that reveals the notes written between steps and finds none.

The notes she has in mind are progress updates, short remarks from Claude between tool calls. Their display setting, `thinking.display` set to `"updates"` with the `thinking-display-updates-2026-08-18` beta, is available only on the Messages API. A Managed Agents agent has no `thinking` field, which leaves no place for a display setting.

With Managed Agents, the way to follow an agent's progress is session events, so the dashboard should be built on those. The beta `"updates"` value applies only to parts of the product that call the Messages API with a supported model.